Description is the competency in the AI Fluency Framework that deals with communication between a person and an AI. It covers three aspects of that communication: product, process and performance. Description is one of the four Ds taught in Claude Academy's AI Fluency for Students course, where the others are Delegation, Discernment and Diligence.